`cma-server` sits at the center of a self-hosted Claude Managed Agents deployment. It answers API requests, drives the agent loop, and calls your inference provider, the place model calls are sent, each time the agent needs the model. It also stores agents, sessions, and every session's history, using PostgreSQL 16 or later as its database. The server can run with no database, but then its data exists only in memory and is erased by a restart.